**Reading a results table: four rows, two cost limits**

The invented figures below come from the end of a measured latency search on a Claude API workload. Each row is a configuration (model, effort and thinking setting) with its combination of changes. The baseline costs $0.10 per task, and the user set a cost limit of $0.15.

| Row | Seconds | Quality bar | Second-wait limit | Cost per task |
|---|---|---|---|---|
| A | 9.0 | clears | holds | $0.09 |
| B | 6.5 | clears | holds | $0.14 |
| C | 5.0 | fails | holds | $0.08 |
| D | 4.5 | clears | holds | $0.19 |

Eligibility comes before speed. A row must clear the quality bar, hold any limit on the second wait (a waiting time tracked beside the chosen one) and stay within the cost limit. C fails on quality and D on cost, although they are the quickest rows.

Row A is the first result, the fastest eligible row costing no more than the baseline, and it shows what the changes deliver without added spend. Row B is the second result, the fastest eligible row overall. Suppose B carries a kept change that raises cost per task; such a change, like one that costs quality, is recorded as a trade. The 2.5 seconds between A and B are what the extra dollars buy.

Now lower the cost limit to $0.10. B becomes ineligible and A fills both places, as always happens when the limit is no higher than today's cost. The report states this. In both scenarios each result lists the configurations tied with it and, if the user gave a latency target, whether it meets that target.